**Can the length of my instructions affect how often Claude Opus 4.8 thinks? Since I added several pages of rules to the system prompt, easy questions feel slower.**

It can. With adaptive thinking switched on (`thinking: {type: "adaptive"}`), a large or complex system prompt may lead Claude Opus 4.8 to think more frequently than you want. The trigger responds to prompting, so add guidance along these lines:

```text
Thinking adds latency and should only be used when it will meaningfully improve answer quality — typically for problems that require multistep reasoning. When in doubt, respond directly.
```

Don't ship the change on faith. Compare performance before and after the edit, as you would for any prompting change, to see what it did to your results.